**Q: Do I really have to activate a profile, run my command, then activate the old one again every time I peek at another workspace with `ant`?**

No, a profile can be named for one command only. Either pass `--profile` or set `ANTHROPIC_PROFILE` inline:

```bash
ant --profile other-ws models list
ANTHROPIC_PROFILE=other-ws ant models list
```

Both forms run `models list` against the Claude API as `other-ws`, and the commands after them still use the active profile, such as `default`.

The two differ when `ANTHROPIC_API_KEY` or `ANTHROPIC_AUTH_TOKEN` is set. Those variables override a profile named by `ANTHROPIC_PROFILE`, while the latest `ant` ignores them when you pass `--profile` (unless you pipe a key or token to the command).